**The Instructions for Steward setting**

**Instructions for Steward** holds text that PR Steward, Claude Code's agent for GitHub pull requests, receives on every pull request you open. Go to **PR Steward** in **Settings > Code** on claude.ai, click **Edit** next to the setting, enter up to 1,000 characters, and click **Save changes**. If you selected the **Off** option, select another one to show **Edit**. These instructions ask for small commits and leave reviewer replies to you:

```text
Keep commits small.
Don't reply to reviewers for me.
```